**Who can use the Safety Cases API?**

*What access does someone need for the Safety Cases API on Claude Models on Google Cloud (Anthropic managed), and is it scoped to one workspace?*

The compliance permissions authorize that API, and they apply across every workspace in your organization. Five of them exist:

- `complianceReviewCases.get`: `GET /v1/compliance/review/cases/{id}`
- `complianceReviewCases.list`: `GET /v1/compliance/review/cases`
- `complianceReviewCases.update`: `POST /v1/compliance/review/cases/{id}/respond`
- `complianceReviewNotices.list`: `GET /v1/compliance/review/notices`
- `complianceReviewItems.get`: `GET /v1/compliance/review/items/{id}`

If you rely on the predefined IAM roles, the person needs `roles/claude.admin`. The roles `roles/claude.user` and `roles/claude.viewer` contain none of these five, not even the read-only ones.